Separating infrastructure failures from model failures is a requirement for any eval runner, the program that executes test cases against the Claude API. The runner needs deliberate handling for six situations: a timeout, an API or rate-limit error that persists after retries, an unparseable output, a response cut off at `max_tokens`, a tool that threw, and a grader that itself failed. When any of these is silently scored as 0, or as a pass, and mixed in with real answers, the headline score is contaminated.